**A live headcount for a yoga studio's online classes**

Carmen builds the schedule page for a yoga studio and wants each online class to show whether it is running and how many people are in it.

The `/webhooks/zoom` handler in the partner-built Zoom plugin's REST + webhooks chaining example tracks both. It keeps in-memory meeting state keyed by `payload.object.id`, updates it according to the event name, and then returns 200.

```js
const state = meetingStore.get(id);
if (state) {
  if (evt === 'meeting.started') state.status = 'in_progress';
  if (evt === 'meeting.ended') state.status = 'ended';
  if (evt === 'meeting.participant_joined') state.participants += 1;
  if (evt === 'meeting.participant_left') state.participants = Math.max(0, state.participants - 1);
}

return res.status(200).send('ok');
```

A start event marks the meeting `in_progress` and an end event marks it `ended`. Joins raise the participant count by one. Departures lower it by one, and `Math.max` keeps the count from dropping below zero.